Picking one thing, putting it above all else and making it "a true best-in-the-world experience" is a strategy that rests on a belief about the market for coding tools: that there is not just one product for all of code or all of software engineering. That belief and the strategy built on it were described to Anthropic by Scott Wu, speaking as CEO of Cognition, the company whose product is the AI software engineer Devin.